Confining an agent's web tools to specific hosts through the environment works under a single networking mode in Claude Managed Agents. The environment (the sandbox config) holds a host list, `allowed_hosts`, which bounds `web_fetch` and `web_search` only when `networking` is `limited`. With `unrestricted` networking, the environment places no restriction on those tools, so a developer who wants the environment to limit them chooses `limited`.